`tools/flash_character.py` in the anthropics/claude-desktop-buddy repository loads a GIF character onto the desk pet over USB. It is meant for iterating on a character without the BLE (Bluetooth Low Energy) round-trip. For the example character pack, the invocation is:

```bash
tools/flash_character.py characters/bufo
```

The script stages the pack into `data/` and runs `pio run -t uploadfs` directly over USB.